**Q: I'd love for Claude's drafts to sound more like my own writing. Which personalization feature should I be looking at?**

Look at skills, which add specific behaviors or capabilities to your conversations with Claude. Applying communication patterns based on your own writing or preferences is one of the things they are meant for. Skills are also the feature to use when you want to adjust the tone and format of Claude's responses, or to add specialized capabilities for particular tasks or topics. Someone who wants drafts in their own voice and also wants them laid out a certain way is dealing with two needs that skills cover.